Olu runs a fantasy football draft board as an MCP App, built with `@modelcontextprotocol/ext-apps` 2.x and zod 4.1. The board draws correctly, but Claude never assigns players to teams on screen when asked.

Those actions are app tools, registered with `app.registerTool` in a view, which is one rendered instance of the app's UI in Claude. In the view's console at the **Verbose** level, a line that starts with `Sending message` contains the error:

```
Schema (vendor: zod) does not implement Standard JSON Schema (~standard.jsonSchema)
```

With `@modelcontextprotocol/ext-apps` 2.x, the view responds to `tools/list` with this error when the schema comes from zod 4.1 or earlier. `app.registerTool` needs a schema object from a library that implements Standard Schema with JSON Schema output. Olu fixes the board by upgrading zod to 4.2 or later.